**A 400 or 404 when targeting another organization's Plugin versions**

The status code helps locate the mistake when a version-list request names an organization. A 400 follows from a badly formed value, meaning one that is not a UUID and not an ID starting with `org_`. A 404 follows when the organization lacks Plugins API availability or is not a child of the key's parent. Both responses trace to the `organization_id` query parameter of List Plugin Versions in Anthropic's Plugins API (Claude Enterprise only).